**Q: At what point do I define which bogus zeros to drop from a Claude app's eval: up front, or once I see the results?**

Up front. Pre-register the scrub rule, meaning the condition under which an anomalous zero is removed, before the scores exist. An example rule matches an attempt that completed with score 0 at a wall-clock time and request count far below the task's normal floor. Write the rule down before the hill-climbing loop (change the app, rerun the eval, repeat) produces numbers, and apply it as written. Report both versions of the result: the raw score with every attempt included, and the scrubbed score with the matching zeros taken out.